Research staff at a consultancy keep asking Samuel, the Primary Owner of their Claude Enterprise organization, to let Claude attempt the "prove you're human" puzzles that interrupt its web tasks. Several of those researchers are on custom roles.

The setting he needs is **CAPTCHAs and other human checks**, which lets users pick **Let Claude try** when a CAPTCHA appears. It is off by default on Team and Enterprise plans and unavailable where HIPAA is enabled. Signed in as an Owner or Primary Owner, Samuel opens **Organization settings > Capabilities** and turns it on. A list of roles may open; if so, he reviews which ones are selected and clicks **Turn on**. That review matters for his researchers, because on Enterprise plans a user with a custom role also needs the capability named **CAPTCHAs and other human checks**.